**Deriving a trailing P/E, a margin and a growth rate**

To reach a last-twelve-months (LTM) price-to-earnings ratio, four quarterly earnings-per-share figures are added up and the share price is divided by that total. Dividing gross profit by revenue gives gross margin, and dividing the change in revenue from the year-ago quarter by that year-ago revenue gives year-over-year growth. These calculations appear as sample appendix rows in earnings-preview-single, a skill of the partner-built S&P Global plugin in anthropics/financial-services. Its P/E sample looks like this:

```html
LTM P/E = <a href='#ref-20'>Price $172.35</a> / (<a href='#ref-8'>Q1 EPS $1.47</a> + <a href='#ref-9'>Q2 EPS $1.84</a> + <a href='#ref-10'>Q3 EPS $1.53</a> + <a href='#ref-11'>Q4 EPS $1.80</a>) = $172.35 / $6.64 = 25.9x
```